The valuation football field is a required figure in the report template of Anthropic's initiating-coverage skill, from the equity-research plugin in anthropics/financial-services. It must be a horizontal bar chart that covers all valuation methods. Each bar runs from a method's low end to its high end, and the template shows three: DCF (discounted cash flow) analysis, trading comps on an NTM (next twelve months) basis, and precedent transactions. Every method gets a distinct color, a vertical line marks the current stock price, and the overall valuation range appears at the bottom.